The retention period sets the timing for emptying `slab/` and `media/` before a Claude Platform organization deletes an Amazon S3 storage destination in Enterprise Frontier Safeguards (EFS, in beta). Most contents leave on their own a few days after the period ends for the last data sent there. Delete nothing earlier: you'd lose data, and Anthropic gives no warning. Objects still present afterward should be deleted without a version ID.